Sofia runs a small online language school. She wants a practice partner that answers students' grammar questions at any hour and picks up on whether a learner sounds discouraged or prefers examples about cooking. Her current tool is a static FAQ page plus a feedback form that she reads by hand.

Two of Claude's key capabilities match her two wishes, according to the evaluation log of the Claude Cookbook guide "Retrieval augmented generation" (July 2, 2024, drawing on the documentation of that time). Question answering supports interactive systems such as chatbots, with customer support bots and educational AI tutors as examples. Text analysis supports personalization by understanding sentiment and preferences.

For Sofia, question answering powers the tutor that replaces the FAQ page, and text analysis of students' messages supplies the signals about mood and interests that she uses to tailor the practice.